Where a Claude Tag reply mode comes from depends on whether one is stored. If a Slack channel stores a reply mode, the channel is named as the origin. If none is stored and the read uses `include_inherited=true`, the origin is reported as `default`. Only a channel stores a reply mode, and no settings level passes one on. In the Anthropic Terraform provider, this origin appears in `sources.reply_mode` on the `anthropic_beta_claude_tag_slack_workspace` data source.